**The confirmed winner of the first tau2-bench retail search**

Claude Sonnet 5 at `low` effort with one prompt edit won Anthropic's first tau2-bench retail search with the Claude API skill's `hillclimb` command on September 6, 2026. Three fresh runs put it at 74.3%, compared with 76.0% for the starting point, Claude Opus 5 at default effort. The result stayed within the preset 2-point band by only 0.14 of a task and fell below the 43-of-57 floor that the search had registered. Its five runs spanned 42 to 46 passes, a wider range than the start's 43 to 44.